A manufacturing company's status page compares Claude settings across its subsidiaries in a grid. Some cells show "disabled", yet the subsidiary's administrators say they never had such a switch. The developer finds that his code fills any absent setting with `false`.

The data comes from the Compliance API's effective organization settings endpoint, `GET /v1/compliance/organizations/{org_uuid}/settings`, whose rows are not the same for every organization. A setting is left out when the organization's administrators cannot change it, either because Anthropic policy controls it or because it isn't available to that organization. An absent row means "not controllable by this organization's administrators". It does not mean "off".

He changes the grid to use three states for boolean settings. A returned `true` shows as on, a returned `false` shows as off, and a missing row shows as not controllable.